`tool_choice` types `any` and `tool`, the Claude API settings that force a tool call, are unsupported on eight models: Claude Fable 5.1, Claude Fable 5.2, Claude Mythos 5.1, Claude Mythos 5.2, Claude Opus 5.5, Claude Opus 5.6, Claude Sonnet 5.5 and Claude Sonnet 5.6. Type `any` demands at least one tool call, and type `tool` demands a named tool. A request that sends either value to one of these models fails with a 400:

```
tool_choice: type "tool" and "any" are not supported for this model.
```

The `auto` and `none` types are unaffected.